Sequence matters when a team sets up Claude Code for a large codebase, Anthropic wrote on May 14, 2026, since each layer rests on what was built earlier. CLAUDE.md files are the starting point. Hooks, skills, plugins and MCP servers complete a set of five extension points, and language server protocol (LSP) integrations and subagents are two additional capabilities on top. The five extension points together make up what Anthropic calls the harness, the ecosystem around the model.